**Q: How does the consent template in the corporate-legal `/written-consent` skill begin?**

It starts with a title, a date and an adoption statement. The template in this skill from Anthropic's claude-for-legal repository reads:

```
UNANIMOUS WRITTEN CONSENT
[OF THE BOARD OF DIRECTORS / OF THE [COMMITTEE NAME]]
OF [COMPANY NAME]

[Date]

The undersigned, constituting all of the members of the
[Board of Directors / [Committee]] of [Company Name], a [State] [corporation /
limited liability company] (the "Company"), hereby adopt the following
resolutions by written consent pursuant to [Section X of the [State] General
Corporation Law / applicable operating agreement], in lieu of a meeting:
```

The statement records that the signers are all the members of the board or committee, that they act without a meeting, and which authority they rely on: a section of the state's General Corporation Law or the applicable operating agreement.